**A colleague told me that split metadata is a harmless way to get OAuth working over an MCP tunnel in Claude Enterprise, since only Claude notices. True?**

Other applications can notice. With split metadata, the authorization server's metadata and the MCP server's `/.well-known/oauth-protected-resource` list one hostname for browsers and a tunnel hostname for Claude. The `issuer` changes for each application that validates it, and connected members might need to connect again.

Use it only when no case for the alternative, the **Tunnel OAuth configuration** connector setting, applies. That means no clients on your network read either document to sign in, you can edit both, and you accept tunnel hostnames in them. Your authorization server also must not add its own issuer to the redirect after sign-in, as Keycloak does.